**My Claude Opus 5 request defines several tools, but at this step I need the email one and nothing else. How do I pin it?**

Set the Messages API `tool_choice` parameter to the `tool` type and give the tool's name:

```json
{"type": "tool", "name": "send_email"}
```

Claude must then call `send_email`. Other tools in the request, such as `get_order_info` or `create_invoice`, are off limits, and so is answering with no tool call.

Claude Opus 5 accepts this forced tool use. It works with adaptive thinking but errors with manual extended thinking (`thinking: {type: "enabled"}`). Check before changing models: Claude Fable 5.2 and 5.1, Mythos 5.2 and 5.1, Opus 5.6 and 5.5, and Sonnet 5.6 and 5.5 return a 400 error for this setting.